Which role deleted a file from your Enterprise Frontier Safeguards (EFS) Amazon S3 bucket, and under what source identity? That record exists if you enabled CloudTrail data events for the bucket, though files removed by lifecycle expiry won't be listed. Roles you create for the bucket, the Terraform runner among them, face a naming rule. The bucket policy admits roles with the reserved prefix only when they belong to the same AWS account, have no path and carry the bucket's 20 digest characters and a hyphen next. So your role names and paths must avoid `anthropic-efs-`.